**Q: One of our developers says that Claude started a new turn in a Code session while nobody was typing. How is that possible, and can admins switch it off?**

**A:** The Monitor tool can cause that. Claude Desktop v4.16336.0 (2026-11-03) added it to Code sessions in third-party (3P) deployments, wherever Bash is available. Monitor watches a command, and each new batch of that command's output starts a turn without anyone typing a message. To turn the tool off, put `Monitor` in the `disabledBuiltinTools` setting.